NVIDIA OpenShell, NVIDIA's open source secure runtime software for AI agents, blocks everything unless a rule allows it. According to Anthropic's description, it checks each tool an agent tries to use and applies rules to the files, network connections and data the agent accesses. The rules are enforced outside the agent. OpenShell logs every decision, whether it allowed or blocked the action.